On the **API keys** page of the Claude Console, each listed credential is called just an "API key". The fuller name for these is Developer API key, which sets them apart from Admin API keys that manage an organization and can't call Claude. Personal keys and service account keys are both types of Developer API key.